Players in Mateo's online role-playing group type "roll that again" every time they want fresh dice. He runs the group's MCP server and would like a button in the dice display to repeat the same roll.

His display is an MCP App, interactive UI rendered inside a Claude conversation. The MCP Apps SDK's JavaScript browser client has a method for this: `app.callServerTool` calls a server tool again through the host and returns the result. The quickstart's **Roll again** button saves the arguments delivered to `ontoolinput`, sends them back and renders what comes back:

```js
let lastArgs = { sides: 6, count: 1 };
app.ontoolinput = ({ arguments: args }) => { if (args) lastArgs = { ...lastArgs, ...args }; };
app.ontoolresult = show;
document.getElementById("again").onclick = async () =>
  show(await app.callServerTool({ name: "roll_dice", arguments: lastArgs }));
await app.connect();
```

`app` is the `App` instance, and `show` is the function that draws a result. It handles both the pushed result and the button's result.